When someone wants scientific research tools available in an ordinary Claude chat, whether they use Claude on the web, on the desktop, or on mobile, the thing to add is Claude Science. This current version lives within Claude itself and extends chats on all three of those platforms with tools meant for research work.